Retirement of Claude Opus 5, the legacy Opus model with Claude API ID `claude-opus-5`, is listed as "not sooner than July 24, 2027." The wording sets a lower bound and does not fix the actual retirement day. Since the model was released on July 24, 2026, that bound falls one year after release. Its present status is Active (legacy), and Claude Opus 5.6 is the current Opus model.